Many harnesses summarize with a separate prompt on a different model. The Claude API's server-side route works differently: the summarization call stays on the model the conversation uses, under its `system`, `tools` and `thinking` settings, and repeats precisely the `messages` of one earlier request. Adding `"compaction": {"type": "summarize"}` turns that repeat into an on-demand compaction request. Because the feature is a beta, the `compact-2026-09-04` header must accompany the call, and it must also accompany every request that includes the signed `compaction` block it returns.